**Q: Quickest Zoom Team Chat sample to check that events are flowing?**

A minimal webhook bot. The sample comparison in the Team Chat skill of the partner-built Zoom plugin (part of Anthropic's knowledge-work-plugins repository on GitHub) says this shape fits best when you want to validate event flow quickly. It credits the minimal webhook bot with two strengths: the fastest setup, and an easy review of signature verification. The watch-out it records concerns state. A minimal webhook bot usually holds its state in memory only, rather than in a file or a database.